**`anthropic-beta` and `x-stainless-helper` headers**

`anthropic-beta` and `x-stainless-helper` are the headers that hold a list in the Claude SDKs, and both are comma-joined. Contributors merge `x-stainless-helper` through the existing helper. Its values must not be renamed, because they are shared with the other SDKs and telemetry matches on them. These header rules appear among the rules that the Claude SDKs share, in the CLAUDE.md of Anthropic's anthropic-sdk-rust repository.